**I'm new to the anthropics/healthcare repo and haven't opened the example note for clinical-note-extract yet. What kind of document is it, and what parts does it have?**

The synthetic sample note bundled with Anthropic's clinical-note-extract skill is written as a pulmonary consult for COPD (chronic obstructive pulmonary disease), about a made-up patient. After a short header, it runs through these sections in order: reason for consult, HPI (history of present illness), PMH (past medical history), medications, a pulmonary function test (PFT) table, interpretation, and assessment/plan.

The PFT table has three columns: pre-bronchodilator, post-bronchodilator, and percent predicted for the post-bronchodilator value. Its first rows read:

```
                  Pre-BD     Post-BD    %Pred (post)
FEV1 (L)          1.08       1.21       47
```

The note ends with a numbered plan and an electronic signature from a fictional pulmonologist.